**testdino-health: when `health` comes first**

The `testdino-health` skill, part of the TestDino plugin in anthropics/claude-plugins-community, sets an order for Claude's tool calls. When the project context is ambiguous, Claude is told always to call TestDino's `health` tool before any other TestDino tool. A related instruction covers project-specific TestDino actions: if the `projectId`, the identifier of a TestDino project, is unknown, Claude should start with `health` before taking them. The `health` tool reports, among other things, the organizations and projects that the user can access.